The review-reputation skill's example report, from Anthropic's small-business plugin, ends with "Do these three things this week," a list of concrete actions tied to evidence in the report. For Okonkwo Mechanical, the first is to call Dana R., the highest-value quiet customer. The second is to order parts before the tech leaves, backed by eleven signals across three sources. The third is to confirm every job the day before, backed by six scheduling signals.